# Design note: workflows around MCP tasks that ask for input in Claude Code

An MCP task is a long job run by an MCP server, and it can ask the user something midway by opening an elicitation dialog. Three choices shape a workflow that relies on such tasks.

## Where the session runs

An interactive terminal session shows the dialog, although an open `/tasks` view hides it until closed. From v2.1.324, `Esc` defers the question unless Claude has been set to wait for the result. The question returns when you press `Enter` in the task's details under `/tasks`.

Automation gets no such chance. In Agent SDK sessions and `claude -p` runs, a question from a task makes Claude Code request cancellation from the server. Neither an `Elicitation` hook nor the Agent SDK's `onElicitation` callback can step in, since Claude Code invokes neither.

## Who makes the call

Outside the cloud, a task can start from the main conversation or from certain subagents. The subagent route needs v2.1.331 or later, an interactive terminal session that fetches feature flags, and a non-fork subagent launched by the main conversation. If the server is defined in that subagent's own file, the call can't become a task.

## How to abandon a job

Asking Claude to stop the task, or pressing `x` on it in `/tasks`, permanently ends Claude Code's tracking. The server is asked to cancel but might finish regardless, so a workflow shouldn't assume that stopping prevents the work. A disconnected server has to be reconnected through `/mcp` first, so that the cancel request can be sent.